An engineering director planning next quarter has one developer to spare. He needs evidence on how long it took another company to add automated code fixing, how many people it needed, and what upkeep followed.

Anthropic's case study on Sentry, the software monitoring platform, gives one data point. A single engineer shipped Sentry's initial integration with Claude Managed Agents in weeks instead of months. Managed Agents supplied the agent runtime and sandboxing, so the team did not have to build them for Seer, Sentry's AI debugging agent.

On upkeep, Indragie Karunaratne, Sentry's Senior Director of Engineering, AI/ML, said: “Managed Agents not only allowed us to build the initial integration in weeks instead of months, but has also eliminated the ongoing operational overhead of maintaining bespoke agent infrastructure.” The timeline refers to the initial integration.